`--transform` with a GJSON path, combined with `--format jsonl`, reshapes what `ant beta:sessions:events stream` prints for a Claude Managed Agents session (beta) in Anthropic's `ant` CLI:

```sh
ant beta:sessions:events stream --session-id "$SID" \
  --transform '{type,text:content.#(type=="text").text,err:error.message}' --format jsonl
```

Each event becomes one JSON line with three fields. `type` is the event's type. `text` comes from the content entry whose type is `text`, which the `content.#(type=="text").text` path selects. `err` is filled from `error.message`.